Bashir handles billing integration for a software reseller. His PHP service treats every spending-related refusal from the Claude API the same way, and the account managers keep asking which kind of limit or authorization problem a customer hit.

Anthropic PHP SDK version 1.10.0 (2026-11-17) added codes that separate these cases: `contract_spend_limit_reached` on messages, `user_profile_billing_not_authorized`, and error codes for linked billing refusals. Bashir can read the code with `getErrorCode()` on `APIStatusException`, available since version 1.5.0 (2026-11-04), and route each case to a different message.

Version 1.10.0 also added support for the `billing_policy` request parameter, which was in beta in that release. For the operations side, it added webhook events for external key failure and recovery.